Mariam, an operations engineer at a logistics firm, fixed a small mistake in an open-source plugin her team uses and sent the change upstream for the first time. She wants to know whether anything legal stands between her change and the main codebase.

In the GitHub repository anthropics/claude-tag-plugins, one step does. The repository holds plugins for @claude that connect the agent to common SaaS services, with each service as its own plugin. Its CONTRIBUTING.md says a contributor must sign Anthropic's Contributor License Agreement (CLA) before the maintainers can merge a pull request.

Mariam does not have to search for the procedure. The first time someone opens a pull request, the CLA bot comments on it with instructions. She reads that comment, follows the instructions and signs, which clears the CLA requirement for merging.